A prototype that writes commentary for amateur cycling races works well against the Claude API, and the club's volunteer developer now has to move it to Google Cloud. Expecting different names there, she has begun a helper function that translates model names per provider.

For Claude Opus 5.6, that helper has nothing to translate. The model is available through Claude Models on Google Cloud in two offerings, Google managed and Anthropic managed, and both use the same model ID as the Claude API:

```text
claude-opus-5-6
```

She can keep the existing ID whichever offering the club picks. Because Google Cloud is a cloud platform, she should check the model-specific data retention requirements first: Claude Opus 5.6 requires 30-day data retention unless the organization is eligible to use it with zero data retention.